**"One click" installation of Claude Code**

A "one click" install is a simplified way for people in an organization to get Claude Code onto their setup. The organization creates it, and the recommendation applies specifically to those with a custom development environment. In that situation, a one click path is key to growing adoption of Claude Code across the organization. It belongs to the practice of simplifying deployment.